A documentation agency wants an assistant to update a client's manual. One job needs the client's repository, a style guide file, notes saved from earlier work and a login for an external tool server. The developer wonders where all these per-job pieces belong. In Claude Managed Agents, the Session (`/v1/sessions`), a stateful interaction with a pre-created agent, carries them. Resources are attached at startup and can be files, repos or memory stores, which covers the style guide, the repository and the saved notes. Vault IDs are references to MCP credentials, which covers the login for the MCP server. The conversation is the third piece, an event stream that flows in and out. The agency attaches the resources when the session starts and exchanges events with it from there.